An insurance-quote explainer runs in pods on Azure Kubernetes Service (AKS), and its team disagrees over who should vouch for those pods when they call Claude: the company's Microsoft directory or the cluster itself. Workload Identity Federation (WIF), which swaps a signed identity token for a short-lived Anthropic access token, allows both.

With Entra Workload Identity, the Microsoft Entra tenant is registered with Anthropic as the issuer. The pod first redeems its Kubernetes-projected service account token at Entra, then presents the Entra-issued token to Anthropic.

With WIF with Kubernetes, the pod skips Entra and presents the projected service account token directly. Anthropic then needs the AKS cluster's OpenID Connect (OIDC) issuer registered in place of the Entra tenant.

The issuer registration has to fit the chosen route, because the two routes present tokens signed by different issuers.